An HR systems administrator would like an employee's away reply to be set from the leave calendar, and she wants to see what is currently in place before changing it.

In the Zoom Mail API this is the vacation response setting, and the Settings tag has two operations for it. The partner-built Zoom plugin for Claude lists them in `references/mail.md` of its `rest-api` skill, in the `anthropics/knowledge-work-plugins` repository:

```
GET /emails/mailboxes/{email}/settings/vacation  get_mail_vacation_response_setting
PUT /emails/mailboxes/{email}/settings/vacation  update_mailbox_vacation_response_setting
```

Both share one path. She reads the setting with GET and updates it with PUT. The operation IDs differ slightly in wording: the read uses `mail` (`get_mail_vacation_response_setting`) and the update uses `mailbox` (`update_mailbox_vacation_response_setting`).